**Q: When my code uploads a file or submits a batch to the Claude API, does it go into one shared pool for the whole organization?**

It does not. In a Claude Console organization, these resources are tied to a workspace, which is a division inside the organization. There is always a default workspace, and you may have added others for teams or environments.

Every request to Claude runs in exactly one workspace, and whatever files and batches that request creates remain in that same workspace. Suppose you have added workspaces for staging and production: a batch created by a request running in staging stays in staging. When you are trying to locate a file or batch, first work out which workspace the creating request ran in.